An API key obtained at app.qodo.ai and configured in `~/.qodo/config.json` is the setup requirement for bringing Qodo's coding standards and code review into Claude Code. The key is a Qodo API key, and the tool that needs it is the Qodo plugin listed in the Claude plugin marketplace, whose skills are `qodo-get-rules` and `qodo-pr-resolver`.